**Q: What happens if I start m5-onboard's `onboard.py` without esptool installed? I sometimes run it inside a venv, and sometimes from CI with no terminal.**

`onboard.py`, the orchestrator of the m5-onboard skill in Anthropic's cwc-makers plugin, runs a preflight check at startup. If `esptool` is missing, it lists what is needed and asks whether to install it now. The same applies to `pyserial` in the rare case that `scripts/vendor/` has been pruned. On `Y` or Enter it installs into the current interpreter and then verifies:

```bash
python -m pip install --user <missing>
```

Inside a venv it drops `--user`, so the install lands in the venv's site-packages. Non-interactive callers, such as piped stdin or CI, get a manual-install hint instead of a prompt.